**Cloud providers and the Claude apps gateway in Claude Code 2.1.331**

Organizations can run Claude Code against a cloud provider's platform or through the Claude apps gateway. Release 2.1.331 brought additions to both routes.

On the provider side, Code Mode gained support in terminal sessions on four platforms: Amazon Bedrock, Google Cloud's Agent Platform, Microsoft Foundry and Claude Platform on AWS. The changelog entry names terminal sessions specifically. Code Mode's tool search was improved in the same version, and it now displays more of the description of an MCP (Model Context Protocol) tool, including the tool's limits, formats and defaults.

The gateway received two additions related to sign-in. Both involve settings under `oidc`, which stands for OpenID Connect, a sign-in protocol that relies on an identity provider (IdP).

The first concerns group membership. The new setting `oidc.groups_jsonpath` lets the gateway read groups when they arrive in a list of objects: it takes them from the entries of that list that match. Matching is expressed in JSONPath, the query language for JSON specified in RFC 9535, of which the gateway accepts only a small subset.

The second concerns the route that sign-in requests take. A gateway configured with `oidc.use_proxy: true` can also be given the environment variable `CLAUDE_GATEWAY_IDP_CONNECT_BY_HOSTNAME=1`. Under that combination, the proxy is handed the IdP's hostname on sign-in requests, provided the IdP uses `https`. Having `NO_PROXY` set does not prevent this.